An operations lead at an asset manager keeps an internal inventory of every add-on the investment staff use with Claude, and for each one he records the exact actions it exposes. A portfolio manager has asked for a research provider's add-on, so he needs its complete list.

The BWG Global Research plugin for Claude provides nine tools, named as follows in its Claude Marketplace listing:

```
bwg_cancel_event_registration
bwg_forward_schedule
bwg_forward_schedule_changes
bwg_my_registered_events
bwg_register_event
bwg_search_documents
bwg_search_shared_custom_library
fetch
fetch_shared_custom_library
```

Seven names begin with the `bwg_` prefix, while `fetch` and `fetch_shared_custom_library` do not. BWG describes the plugin as a way for investors to search its Library, see its upcoming research schedule and get added to upcoming forums, based on subscription entitlements.